# Worked example: certificates for an Anthropic MCP tunnel

In the stack built by the mcp-tunnels plugin's `/create-docker-mcp-tunnel` command, Anthropic's proxy, mcp-proxy, presents a certificate signed by a certificate authority (CA) that the user controls. The command generates both with OpenSSL, inside the deployment directory, with `TUNNEL_DOMAIN` already set.

First comes the self-signed CA, an RSA 2048 key with a certificate valid for 3650 days:

```bash
openssl req -x509 -newkey rsa:2048 -nodes \
  -keyout data/ca.key -out data/ca.crt \
  -days 3650 -subj "/CN=mcp-tunnel-ca" \
  -addext "basicConstraints=critical,CA:TRUE" \
  -addext "keyUsage=critical,keyCertSign,cRLSign" \
  -addext "subjectKeyIdentifier=hash"
```

Spelling out the extensions with `-addext` means the CA satisfies the tunnel's certificate requirements whatever the distribution's `openssl.cnf` defaults are.

Next is the server certificate, also RSA 2048, signed by that CA for 90 days:

```bash
cat > data/tls.ext <<EOF
subjectAltName = DNS:${TUNNEL_DOMAIN},DNS:*.${TUNNEL_DOMAIN}
authorityKeyIdentifier = keyid,issuer
extendedKeyUsage = serverAuth
EOF

openssl req -newkey rsa:2048 -nodes \
  -keyout data/tls.key -out /tmp/server.csr \
  -subj "/CN=${TUNNEL_DOMAIN}"
openssl x509 -req -in /tmp/server.csr \
  -CA data/ca.crt -CAkey data/ca.key -CAcreateserial \
  -out data/tls.crt -days 90 -extfile data/tls.ext

chmod 644 data/tls.key
```

For a domain of `abcd1234.tunnel.anthropic.com`, the common name is that domain, and the subject alternative names are the domain and `*.abcd1234.tunnel.anthropic.com`.

The signing step takes `-extfile` instead of `-copy_extensions`, an option found only in OpenSSL 3.0 and later. This choice keeps the commands usable on OpenSSL 1.1.x and adds the `AuthorityKeyIdentifier` that mcp-proxy requires. The final `chmod 644` is mandatory: OpenSSL writes the key with mode `0600`, and the proxy container, running as a non-root user, has to read it.